# Timeline of INC-2030, a fictional incident in Anthropic's On-Call Kit

Anthropic's On-Call Kit, published on GitHub as anthropics/oncall-kit, includes a made-up incident thread at `test-fixtures/corpus/threads/INC-2030.md`. Its heading reads "INC-2030 — 2026-05-17 (FICTIONAL — test fixture)", so the thread records no real outage. The invented events run in this order:

- **16:10**: Release r-4412 goes out, according to the character Priya Shah.
- **16:12**: The climb in 5xx responses (HTTP server errors) becomes visible in the panel.
- **16:52**: The account alerts-bot posts that `deploy-error-rate` is firing. Priya Shah traces the error spike to r-4412 and notes that the alert took 40 minutes to fire.
- **During the discussion**: Mel Ortiz replies, "that threshold is way too slack then." Priya Shah says the rollback comes first, then agrees and adds that the "window should be 5m not 30m for this one." The window is the span of time over which the alert evaluates the error rate.
- **+36m**: Priya Shah reports that the rollback is done and the baseline is restored, and raises a flag for alert review: "`deploy-error-rate` fired 40m late."

The story therefore contains two separate problems. The bad release is fixed inside the thread by rolling it back. The slow alert is not changed inside the thread; it is only flagged for review, with a five-minute window proposed in place of the thirty-minute one.

The kit itself is a reference implementation for putting Claude in a team's incident channel. It is not maintained and does not accept contributions. The fixture file carries an Anthropic PBC 2026 copyright notice and the Apache-2.0 license identifier.